**User messages during non-`wait` tool calls**

`wait` is the tool that Claude calls on the Messages API when an async tool call is running and it has nothing else to do or say. Its answer is where Anthropic's recommended text asking Claude to reply to the user goes. When a user message arrives while Claude is calling other tools, no wait answer exists to hold that text, and Claude's reply often doesn't reach the application. Keep a message that isn't urgent until Claude calls only `wait` or ends its turn.